The `/archive` subpath works the same way syntactically for agents and sessions in the Claude Managed Agents beta: a `POST` to the resource's path with `/archive` appended. Deletion is where the two resources differ.

```
POST   /v1/agents/{agent_id}/archive       ArchiveAgent
POST   /v1/sessions/{session_id}/archive   ArchiveSession
DELETE /v1/sessions/{session_id}           DeleteSession
```

ArchiveAgent is permanent, with no unarchive. Sessions have both an archive and a delete endpoint, while agents have archive alone. These requests need the `anthropic-beta: managed-agents-2026-04-01` header.